**How to check whether Claude can work with your material**

Before handing a task to Claude, it helps to confirm that Claude can understand the files involved and reach the services where the data is kept. These steps follow Anthropic's Claude product overview page and use a monthly reporting job as the example.

1. **List what the job needs.** In this case there is an Excel workbook, last month's PowerPoint deck, an XML data file, a Jupyter notebook and some records held in a business application.

2. **Check the spreadsheet and deck.** Anthropic lists .xlsx, .xls and .xlsm as the Excel formats that Claude can understand, and .pptx and .ppt as the PowerPoint formats.

3. **Check the data files and notebook.** XML (.xml) is one of three data and config formats on Anthropic's list. The other two are YAML (.yaml, .yml) and TOML (.toml). Jupyter notebooks, with the .ipynb extension, are listed as well.

4. **Look up the business application.** Connectors are how Claude connects with many tools, databases and applications so that it can do more relevant work. Visit the Connectors page to see whether the service is available.

5. **Consider Connectors for remaining files.** Anthropic notes that, beyond the listed file types, Connectors can also be used to view additional files.

With those checks done, state the goal in plain language and point Claude to the files and tools that it should access.